Context7, Upstash's documentation plugin in the Claude marketplace, is described in its listing as a solution to a common problem with LLMs. The listing says that outdated training data leads to hallucinated APIs and deprecated code patterns. Rather than depend on that stale information, Context7 fetches current documentation from source repositories and delivers it into prompts.